**`anthropic-user-profile-id` on requests you fund**

`anthropic-user-profile-id` is the Claude API header that names a customer's user profile and makes a request count in that profile's usage, whoever pays. In Linked billing, part of the Claude Platform OAuth beta, it stays on the request even when your own organization covers the cost. To take the cost, omit `billing_policy` from the body, or send it with `bill_to` set to `"self"`. Either form is refused with `linked_billing_required` if Anthropic has limited your organization to billing customers.